**I've been skipping low effort on mid-tier Claude models for my hardest eval. Would a structured cost search skip it too?**

No, it goes there next. In the model × effort walk, a cell is one model tier at one effort level, and the incumbent is the passing cell to beat on cost. After a pass, the walk steps down a tier into cells projected under the incumbent's cost. Replaying a measured frontier-hard migration, the entry tier's medium cell becomes the incumbent after a second run, and the following probe is the mid tier's low-effort cell. The real program never ran that cell, although it was projected cheaper than the cells the program did run, so its score is unknown. On a fail, the walk would step right to mid-tier medium.